Scouting a task first and then delegating it to parallel subagents, by default and across a whole session, suits jobs where thoroughness is worth a much larger token spend. A single user request can open many subagent conversations, and that multiplies token usage. For work that does not merit the expense, the behavior is better left off. On the Claude API, developers build this session-level permission with mid-conversation system messages (where the model and platform support them), and it is called an orchestration mode.